# Code review: OAuth metadata for a Claude Office add-in connector

A team wants users of the Claude for M365 add-ins, deployed on a third-party platform (here an LLM gateway), to sign in to the MCP server at `https://mcp.example.com/mcp`. The server's protected-resource metadata (RFC 9728) reads:

```json
{
  "resource": "https://mcp.example.com/admin",
  "authorization_servers": ["https://old.example.com", "https://login.example.com"]
}
```

The intended authorization server publishes:

```json
{
  "issuer": "https://login.example.com",
  "authorization_endpoint": "https://login.example.com/authorize",
  "token_endpoint": "https://login.example.com:8443/token",
  "registration_endpoint": "https://login.example.com/register"
}
```

**`resource` is off the path.** The add-in uses this metadata only when `resource` is on the MCP server's origin, at the server's path or a parent of it. `/admin` is neither. Change it to `https://mcp.example.com/mcp`.

**The array order is wrong.** Only the first entry of `authorization_servers` is read, so `https://login.example.com` is never seen. Move it to the front.

**The token endpoint leaves the origin.** All four fields shown must share the authorization server's scheme, host, and port, and the scheme must be `https`. Port 8443 makes `token_endpoint` a different origin, and the add-in refuses such metadata.

**The separate host is acceptable.** An authorization server may differ in origin from the MCP server when protected-resource metadata names it. It still has to meet every OAuth sign-in requirement, including open registration, and serve its own RFC 8414 or OpenID Connect Discovery metadata with an `issuer` matching the `authorization_servers` entry. That match holds after the reorder.

**One behavior needs confirming.** Once the add-in uses the protected-resource metadata, it passes the `resource` value as the RFC 8707 `resource` parameter on both authorization and token requests. Check that `login.example.com` accepts it.